**Q: If I accept the options marked "(Default)" when `/claude-api latency-optimize` asks about restrictions, what have I agreed to on cost and quality?**

You've picked the two strictest settings. On cost, the default is "No extra cost": total cost per task stays at or below today's, and paid options count only if savings elsewhere cover them. On quality, the default is "No drop": every change that fits gets tested, but only those scoring at least as well as your current setup on your project's eval are kept, allowing for normal run-to-run noise. The quality setting depends on having an eval. A Claude project without one isn't asked the quality question, and its results are labeled "quality not checked".